**`task_budget.total` may sit above or below `max_tokens`**

`task_budget.total` counts tokens for a complete agentic loop, which may span many Claude Messages API requests, whereas `max_tokens` limits each request individually. Because the two measure different spans, neither has to be at or below the other. This Python request for Claude Opus 5.6, using the task budgets beta, makes the per-request cap the larger one:

```python
import anthropic

client = anthropic.Anthropic()

with client.beta.messages.stream(
    model="claude-opus-5-6",
    max_tokens=128000,
    output_config={"task_budget": {"type": "tokens", "total": 64000}},
    messages=[{"role": "user", "content": "Propose a refactor plan."}],
    betas=["task-budgets-2026-03-13"],
) as stream:
    response = stream.get_final_message()
```